**Q: We've moved our Confluence integration to v2, but I believe tagging a page with a label still requires v1. Am I right?**

Yes. According to the endpoint reference in the confluence-api skill of Anthropic's claude-tag-plugins repository, Confluence labels have no v2 write endpoint yet. Labels are added with the v1 call `POST /rest/api/content/{id}/label`, whose body is a JSON array of objects with a `prefix` and a `name`:

```
[{"prefix":"global","name":"howto"}]
```

Removal goes through v1 too: call `DELETE /rest/api/content/{id}/label` and identify the label with the `name` param. Reading labels does work in v2, for example with `GET /api/v2/pages/{id}/labels` for the labels on a page.